`response.stop_reason == "tool_use" and tool_results` guards the resume step for a mixed server and client tool turn in the Anthropic Python SDK for the Claude API. Here `tool_results` is your list of `tool_result` blocks, while `tools` and `messages` are the values from the first request:

```python
if response.stop_reason == "tool_use" and tool_results:
    continuation = client.messages.create(
        model="claude-opus-5-6",
        max_tokens=4096,
        tools=tools,
        messages=[
            *messages,
            {"role": "assistant", "content": response.content},
            {"role": "user", "content": tool_results},
        ],
    )
```

Passing the same `tools` keeps the waiting server tool defined so the API can run it.